`SKILL.md`, the instruction file of a custom skill, is read in full by Claude every time the skill loads. Long material that Claude needs only some of the time is therefore better kept in a separate file that `SKILL.md` points to. Claude opens such a file only when a step calls for it. The arrangement keeps the skill quick to load and leaves more of the conversation for the actual task. A pointer can be one line:

```markdown
2. For wording, follow `references/voice-and-tone.md`.
```